Recording who performed an Anthropic Compliance API Security posture activity in an Open Cybersecurity Schema Framework (OCSF) 1.6.0 event involves two general steps. The kind of actor, for example `user_actor`, is preserved verbatim by moving `actor.type` into `unmapped.actor.type`. The event also declares the optional attribute set, called a profile in OCSF, that carries `actor`. That declaration is the entry `host` in `metadata.profiles`.